`channel-digest`, the partner-built Slack plugin's command for summarizing several Slack channels (GitHub repository anthropics/knowledge-work-plugins), includes a rule for channels that have no recent activity. Claude is told to note that such a channel has been quiet. It is also told to mention when the last message was posted, on the condition that this information is visible.